Back from three weeks of leave, an engineer on a car-rental chatbot opens a terminal and can't remember which account her tools point at. Her team uses one Claude Platform workspace for experiments and another for the live product, and she is about to run a series of `curl` tests with the token from her `ant` CLI login.

The `ant` CLI answers the question in one command:

```bash
ant auth status
```

It shows which organization and workspace she is logged in to, so she can confirm the target before sending anything to the Claude API. The same command also warns when an environment variable is overriding the login. With the organization and workspace confirmed, she can pass the output of `ant auth print-credentials --access-token` to `curl` in the `Authorization` header as a bearer token.